`level` is an optional field on the input of Claude Code's `ReportFindings` tool (v2.1.196 or later), which reports code-review findings as a structured list. The TypeScript Agent SDK types it as:

```typescript
level?: "low" | "medium" | "high" | "xhigh" | "max";
```

It records the effort level that Claude reports for the review. Claude Code does not check it against the level at which the review actually ran, so the reported value and the real one can differ.